Results from a Promptfoo evaluation in Anthropic's claude-cookbooks Retrieval Augmented Generation (RAG) cookbook can be read in several places. Once the run finishes, they appear in the terminal for every row of the dataset. They can also go to an output file, for which Promptfoo supports many formats. A third option is the Promptfoo UI viewer, opened with this command:

```
npx promptfoo@latest view
```